At the close of each season, a sports league's operations developer wants old Claude projects gone, but one refuses to disappear and the reply mentions conversations still tied to it.

In the Claude Compliance API, `DELETE /v1/compliance/apps/projects/{project_id}` returns a 409 for a classic project (one whose `is_coordinated` is `false`) while chats remain attached. The chats have to be cleared first:

```text
GET /v1/compliance/apps/chats?user_ids[]={user_id}&project_ids[]={project_id}
DELETE /v1/compliance/apps/chats/{claude_chat_id}
DELETE /v1/compliance/apps/projects/{project_id}
```

The first call lists the project's chats. Its `project_ids[]` filter works only alongside at least one `user_ids[]` value, so the developer collects user IDs through List organization users beforehand. The second call runs once for each chat found. The third call retries the project delete. The conflict response has type `invalid_request_error`, which 400 responses share, so the script should detect it by the 409 status.